**Q: How long does a `browser_batch` call get in Claude in Chrome? I've had long ones finish their work and then the result never came back.**

A long `browser_batch` call has 150 seconds to answer, starting with Claude Code 2.1.326. That release, dated November 16, 2026, raised the allowance from 90 seconds, with the aim that fewer finished results are lost. What you describe fits that problem, so check your version with `claude --version`. On a version before 2.1.326, updating gives each long call an extra minute. The limit was raised and not removed, and the release promised fewer lost results, so a call that needs more than 150 seconds can still run out of time.